To save typing, an administrator who looks after Ubuntu workstations protects a whole group of similarly named files from being overwritten with a single pattern ending in an asterisk. A later test shows that a command run through Claude Code is not held back by that entry.

The explanation appears in the HIPAA settings example in the anthropics/claude-code repository. The setting involved is `sandbox.filesystem.denyWrite`, the list of paths that sandboxed commands may not write to. On Linux and WSL2, a `denyWrite` entry that contains a wildcard is skipped.

Paths must be spelled out on those platforms. The administrator removes the pattern and lists each file by its path. Windows users who run the terminal in WSL2 are under the same rule. The README refers readers to "Sandbox path prefixes" for more on how these paths are written.